Looking for a timeout setting, the developer of a satellite-imagery assistant comes up empty. His Claude Opus 4.8 agent starts hour-long tile-processing jobs, and he expected the API to hold the line open, list pending jobs, and give up on stalled ones.

With async tools, the Messages API does none of that. It keeps no connection open during a wait, measures no timeout, and doesn't report which calls are running. The only place it reads a call's state from is the conversation, where a `tool_result` with `status: "running"` leaves a call open. Four duties belong to the application: running the processing, keeping track of the running calls, doing the waiting, and sending each result when it's ready. A deadline for a stalled job is therefore something his own code has to measure.